A veteran world history teacher tells Claude that her students question every document's author and purpose as a regular habit. She wants to know whether her below-level group still gets a basic annotation frame.

Her confirmation changes the scaffold. By default, the social studies reference of Anthropic's `k12-lesson-differentiation` skill tells Claude to use a guided annotation frame as the primary below-level scaffold: either SOAPS (Source, Occasion, Audience, Purpose, Subject) or HAPP (Historical context, Audience, Purpose, Point of view). That default holds unless the teacher confirms that sourcing is established practice in the class. Once she confirms it, Claude is told to shift the below-level scaffold toward contextualization support. If her lesson targets corroboration, Claude is told to treat sourcing plus contextualization as the prerequisite baseline and scaffold from there.